# Which Anthropic.Vertex version does your C# project need?

Anthropic.Vertex is the part of the Anthropic C# SDK that connects to Claude through Vertex AI. To find a minimum version, list what the project needs and take the highest version that any need requires.

| The project needs | Added in | Released |
|---|---|---|
| Vertex US multi-region endpoint | 0.2.0 | 2026-04-03 |
| Vertex EU region | 0.3.0 | 2026-04-10 |
| Workload Identity Federation, interactive OAuth or auth profiles | 0.4.0 | 2026-05-05 |
| The models claude-mythos-5 and claude-fable-5, with support for server-side fallbacks on refusal | 0.5.0 | 2026-06-09 |
| Client-side fallbacks middleware | 0.5.0 | 2026-06-09 |
| Token counting on the Vertex AI client | 1.1.0 | 2026-12-18 |

The two fallback rows differ in where the work happens. A server-side fallback on refusal is handled on the API side when a request is refused. The client-side middleware runs in the SDK and was added for API providers that do not support server-side fallbacks.

Three cases show how to apply the table:

- A service uses the EU region and authenticates with Workload Identity Federation. The region arrived in 0.3.0 and the authentication method in 0.4.0, so the minimum is 0.4.0.
- An application calls claude-fable-5 on the US multi-region endpoint. The endpoint dates from 0.2.0, but support for the model was added in 0.5.0, which sets the minimum.
- A tool counts tokens before it sends a prompt to claude-mythos-5. Model support came in 0.5.0, while token counting on the Vertex AI client came in 1.1.0, so the tool needs 1.1.0.